To make Argo CD 3.1 or later deploy exactly the Claude Enterprise MCP tunnel chart you verified, identify the chart by its digest. A version doesn't give that guarantee, because Argo CD would then deploy whatever chart the registry is serving. Point an `oci://` source at the chart repository, and keep the digest in `targetRevision`:

```yaml
source:
  repoURL: oci://us-docker.pkg.dev/anthropic-public-registry/charts/tunnel
  path: .
  targetRevision: <chart-digest>
```